**`append` writes, `messages` reads**

`thread.append(...)` puts messages into a Claude SDK message thread helper and sends nothing, while `thread.messages` returns the conversation in full. Both belong to message threads, the beta feature (header `message-threads-2026-08-12`) where later turns upload only what is new.

| SDK | Add without sending | Full conversation |
| --- | --- | --- |
| C# | `thread.Append(...)` | `thread.Messages` |
| Go | `thread.Append(...)` | `thread.Messages()` |
| Java | `thread.append(...)` | `thread.messages()` |
| PHP | `$thread->append(...)` | `$thread->messages()` |